Kwame is changing an API, and the change touches two repositories: the server he has open in Claude Code and a client library in a separate folder. So far he has been copying client files into the conversation by hand and pasting the suggested edits back.

Claude Code has a feature for multi-repo work that removes the copying. The `--add-dir` flag gives Claude access and permissions to additional folders, and the `/add-dir` command is the slash-command form of the same thing. Kwame can start Claude Code with `--add-dir` for the client library's folder, or use `/add-dir` in his session. Claude then has both repositories within reach. If the pairing turns out to be permanent, his team can add `"additionalDirectories"` to its `settings.json` so that the extra folders are always included.